**Q: I've got my virtual mic and video source registered in the Zoom Video SDK for Linux. Where do I actually push the samples and frames, and with which calls?**

Send from the start-send callbacks: `onMicStartSend` on your `IZoomVideoSDKVirtualAudioMic` and `onStartSend` on your `IZoomVideoSDKVideoSource`. Each class uses the sender object it stored during initialization, an `IZoomVideoSDKAudioSender*` from `onMicInitialize` or an `IZoomVideoSDKVideoSender*` from `onInitialize`. The Zoom plugin's Video SDK for Linux guide gives these two calls:

```cpp
// Audio
audio_sender_->Send(data, len, sampleRate);

// Video
video_sender_->sendVideoFrame(y, u, v, w, h, 0, rotation);
```

The audio call takes the buffer, its length and the sample rate. The video call takes the Y, U and V buffers, width, height, a `0`, and the rotation.